**`CLAUDE_CODE_PROJECT_DIR_NAME` and `selection:clear`**

`CLAUDE_CODE_PROJECT_DIR_NAME` is an optional environment variable that arrived in version 2.1.234 of Claude Code, Anthropic's agentic coding tool. It is meant for hosts that give each session its own config directory, and it lets them choose a short name for the per-project transcript directory. `selection:clear`, added in the same release, is a keybinding action: binding a key to it clears an in-app text selection, and it also works in the agents view.